**Question:** My plan was to train Claude on our contract archive first and study its mistakes afterward. Do I have the fine-tuning sequence right?

**Answer:** The order starts with the mistakes. Fine-tuning Claude for legal summarization, currently possible only through Amazon Bedrock, follows four steps:

1. **Identify errors.** Gather cases where Claude's summaries fell short.
2. **Curate a dataset.** Put those original documents together with your corrected summaries.
3. **Perform fine-tuning.** Retrain the model on that dataset, adjusting its weights and parameters.
4. **Improve iteratively.** Keep adding new examples where Claude underperforms.

Studying mistakes after training does happen, in step four, but error collection also comes first because it determines what the dataset contains.